Kwame, a platform engineer, gave his company's plugin catalog a tidy internal address that forwards to a repository on a public git host. He set no credential and no pin. The plugins never install themselves, and `main.log` reads "its address leads to a public host".

Claude Desktop on 3P logs this for an unpinned git plugin marketplace, meaning a `marketplace.json` catalog in a git repository, when the entry lacks a credential and its server redirects git to a public host. In that state, automatic installation and automatic updates from the marketplace are both off. Kwame's forwarding address is exactly what the message describes.

A related case has the same result. If an unpinned entry without a credential points at a server that gives no answer, Claude Desktop on 3P likewise installs and updates nothing from it automatically.